**Q: Just installed the commercial-legal plugin and my renewal register has nothing in it. Is there a faster way to fill it than typing in each contract?**

There is, provided a contract lifecycle management (CLM) system is connected. The renewal-tracker skill in Anthropic's claude-for-legal repository tells Claude that when the renewal register is empty and the CLM is connected, it should offer Mode 3. That mode scans the CLM for active agreements that have renewal dates and bulk-loads them into the register, the YAML file the skill uses to track cancel-by deadlines. The instruction is to offer the scan, so you decide whether it goes ahead.